`ccr_session_deleted` is an activity type in the Claude Compliance API Activity Feed that records the deletion of a session in the cloud. It can take hours or days to arrive after the Compliance API or the retention policy deletes the session's chat. Its `created_at` is the time of the deletion, so collecting it requires querying older time windows again and deduplicating on `id`. No such activity exists for sessions deleted because a user deleted a scheduled task.